While writing an internal engineering guideline, a staff engineer wants to cite the binding text that says a given MCP feature is being retired. His first instinct is to link the handy summary table listing everything on its way out.

That table is the deprecated registry, `deprecated.mdx`, and SEP-2596 (created 2026-04-17, Final) gives it no normative force of its own. In the Model Context Protocol policy it is a derived view: a single page kept consistent with other records so that implementers can see every Deprecated feature at once. The normative records are the deprecation notice attached to each feature and the entries in the revision changelog.

He can use the registry to find the feature quickly, then cite the feature's own notice and its changelog entry. SEP-2596 is preserved as accepted, so requirements changed later appear in the current specification.